Lukas, a front-end developer, is building a side panel for Claude Code that lists failing tests. The list runs long, and he wants to move through it and press its buttons from the keyboard. He would like working code to study first.

The panel he wants is a pane drawn by a mod, which is a Claude Code plugin of JavaScript or TypeScript event handlers that can draw in the interface. The built-in `diff` mod is a close example, and its code is public in the anthropics/claude-code repository:

```
https://github.com/anthropics/claude-code/tree/main/mods/diff
```

It implements the `/diff` pane, with buttons bound to keyboard actions and scrolling that the mod handles itself. It is a complete plugin with its hooks module and tests. The mod is on in interactive terminal sessions, where Lukas can run `/diff` and compare the pane with the code.